# Worked example: month-to-date usage per model in Claude for Government

It is November 10, 2026, in UTC, and an analyst wants a daily chart of token usage per model from November 1 through today. The tool is the Claude for Government Analytics API, which is in beta.

**Start.** The required `starting_at` becomes `2026-11-01T00:00:00Z`. That is valid RFC 3339 with a UTC offset, falls after July 1, 2026, and lies within the last 365 days.

**Row shape.** `time_bucket_width=1d` produces one row per UTC day (`1h` would give hours), and `group_by[]=model` splits each day by model. The other groupings are `product` and `actor`, the member. With neither parameter, a single total would cover the whole range.

**End.** Omitting `ending_at` normally ends the range at the current time or 31 days after the start, whichever comes first, but it can't be omitted once `time_bucket_width` is set. Sending the current time would lose today, since daily ranges are rounded down to midnight UTC at both ends and the end is not included. Tomorrow's midnight, `2026-11-11T00:00:00Z`, keeps November 10 and stays inside the 31-day maximum.

**Order.** By default, usage rows sort by `total_tokens`, descending. A chart wants dates ascending, which takes `order_by=time` and `order=asc`.

```http
GET https://<claude-for-government-host>/gateway-api/v1/organizations/analytics/usage?starting_at=2026-11-01T00:00:00Z&ending_at=2026-11-11T00:00:00Z&time_bucket_width=1d&group_by[]=model&order_by=time&order=asc
x-api-key: <your-admin-api-key>
anthropic-beta: analytics-usage-cost-2026-08-24
```

Two variations show the rules at work. Sending `2026-11-01T00:00:00-04:00` as the start would not shift the days, which always run midnight to midnight UTC. Removing `time_bucket_width` would make `order_by=time` ineffective and switch rounding to the hour. Sorting by `output_tokens`, `uncached_input_tokens`, or `requests` would still be available, as would `amount` on the cost path.